**New driver per prompt, or keep the old one?**

*I want to ask Claude one thing in the browser, then start a second run with a different request. Must I construct another driver in between?*

One is enough. With the browser toolset (beta) in Anthropic's Python and TypeScript SDKs, the tool runner never closes the toolset, so a single driver instance can serve several runs. In Python:

```python
from anthropic import Anthropic
from example_browser_provider import ExampleBrowser  # made-up provider

client = Anthropic()
with ExampleBrowser() as browser:
    for task in [
        "Open example.com and tell me its heading.",
        "Open example.com and summarize the page.",
    ]:
        runner = client.beta.messages.tool_runner(
            model="claude-opus-5-6",
            max_tokens=1024,
            tools=[browser],
            messages=[{"role": "user", "content": task}],
        )
        for message in runner:
            print(message)
```

Replace the made-up package and class with a real provider's. Because the runner leaves the toolset open, you have to close it once the last run is over.